**The support agent cannot open the company homepage**

A support agent for a software company was limited to `www.example.com`. It then failed to fetch `example.com` and `docs.example.com`. The cause is how Claude Managed Agents (beta header `managed-agents-2026-04-01`) matches entries in `allowed_domains` and `blocked_domains`, the domain lists on its `web_search` and `web_fetch` tools.

An entry matches that host and every subdomain beneath it. It never extends upward or sideways: `docs.example.com` covers neither `example.com` nor `api.example.com`. The `www.` prefix is an ordinary subdomain with no special treatment. Listing the bare domain fixes the problem, as in this Python config entry:

```python
{"name": "web_fetch", "allowed_domains": ["example.com"]}
```

That one entry covers `example.com`, `www.example.com` and `docs.example.com`. Hostname comparison ignores case, so capitalized variants need no entries of their own.